**Q: Does the device or install route change whether Claude offers sign-up when someone adds our connector?**

Yes, but rule out timing first. Confirm that Anthropic has turned on the **Continue with Claude** dialog box, a beta feature, for your listing. If that happened less than 2 hours ago, wait and try again.

After that, consider where the person connects. Claude for iOS and Claude for Android don't display the dialog box. It also doesn't appear when someone adds a plugin, meaning a bundle of connectors and tools, that includes your connector along with others. In the plugin case, it can still show up later, during the plugin's setup.